**Resuming an export after a config change**

A hotel chain's nightly job copies Claude Enterprise spending into a finance database and saves its place whenever it is interrupted. One morning a teammate widens the reporting dates, the job picks up from its saved place, and the first call comes back with a 400 error.

The saved place is a pagination cursor, and on the cost and usage endpoints of the Claude Enterprise Analytics API a cursor belongs to the query that produced it. Passing an old cursor after changing `products[]`, `group_by[]`, `order_by`, the date range, or any filter returns a 400 error.

The job should store the query parameters next to the cursor. On resume, it compares the stored parameters with the current ones. If they match, it continues the sequence. If anything differs, it discards the cursor and requests the first page without one.